**Thinking as room before the first word of the answer**

Thinking gives a Claude model such as Claude Opus 5.6 space to work before committing to a reply. In that space Claude restates the problem, tests approaches, checks results and abandons paths that don't hold up, then writes the answer from what remains. The space matters because Claude produces a response one token at a time, a token being a word or part of one. Without thinking, the opening words are already the answer.